Anthropic Human Review, the review of prompts and responses by a small, specialized team at Anthropic, is always off with Enterprise Frontier Safeguards (EFS, beta). On Claude Platform on AWS, the Claude Console turns it off for the workspace when you save the EFS setting. After the change takes effect, that team stops reviewing the workspace's new prompts and responses, and the job of reviewing Safety Cases passes to your own team.